Dev runs a catering business and asks Claude for a list of everyone he paid for work this year. His QuickBooks connection responds, but only with totals per category and no names.

Anthropic's small-business plugin covers this case in its tax-season-organizer skill. For year-end 1099 prep, the skill tells Claude to query each connected source for all payments made to individuals or businesses for services during the tax year. Payments for goods, refunds and internal transfers stay out of the list.

With the accounting ledger, Claude tries the live connector first and falls back to a CSV export. QuickBooks may return only category-level totals with no breakdown by payee. When that happens, Dev needs to export a Transaction List by Vendor. The detection logic, the wording for the request and the column mapping for each ledger are in `reference/connector-queries.md`.